Can a request reach Claude without any version attached to how the API handles it? It cannot. Whatever the request asks for, it runs under some version of the Claude API. Python developers may not notice this, because the Anthropic Python SDK (the `anthropic` package) settles the choice through its own major version. For example, release 2.0.0 is the first to use `2026-10-21`. A value such as `2026-10-21` is called the API version, and every Claude API request uses one.